**I've built against IP data services before and want the exact tool names. What does the IPGeolocation.io MCP Server expose for looking up addresses, networks and related details?**

For IP and lookup work, the IPGeolocation.io MCP Server, the official MCP server from ipgeolocation.io, includes seven tools: `lookup_ip`, `bulk_lookup_ip`, `get_my_ip`, `lookup_company`, `lookup_currency`, `lookup_network` and `lookup_asn`. Five of them begin with `lookup_`, while `get_my_ip` and `bulk_lookup_ip` follow different naming patterns. Bulk operations in this server use a default cap of 1,000 items per request, which matters for `bulk_lookup_ip`. These seven are part of the server's full set of 16 tools.